**Seeing only the individual grants**

Sofia supports the sales department of a software vendor. A colleague's proposal-writing Plugin has been given to several groups and to a handful of named people, and she wants only the named people. So far she has downloaded everything and deleted rows in a spreadsheet.

The List Plugin Shares endpoint of the Claude Plugins API filters for her. Its optional `target_type` query parameter returns only shares with one kind of target: `organization` (every member), `rbac_group` (one RBAC Group) or `organization_member` (one member).

```bash
curl "https://api.anthropic.com/v1/organizations/plugins/$PLUGIN_ID/shares?target_type=organization_member" \
    -H 'anthropic-version: 2026-10-21' \
    -H "Authorization: Bearer $ANTHROPIC_API_KEY"
```

Changing the value to `organization` would show whether the owner shared it with everyone. The endpoint covers member-owned Plugins in Claude Enterprise organizations.